`display` is a field in the thinking configuration on Claude Platform, and `"omitted"` is one of its values. Setting `display` to `"omitted"` hides thinking text, the reasoning that Claude produces before answering, from users. It is the setting to choose when hiding that text is the only goal. Turning thinking off is a different action: it removes the up-front reasoning itself and lowers quality on tasks with several steps.